Running an eval of a Claude app leaves behind output that is either derived from other files or simply large, such as the rendered report and the transcripts. The recommended way to commit an eval from `/claude-api build-eval` keeps that material untracked while the eval itself is versioned. Four lines accomplish this: one for `report.html`, one for `state.json`, one for the `trajectory/` directory, and the glob `**/traces/` for transcript directories. All four go into the repository's `.gitignore`.